**Connectors missing after starting on a flaky network**

Praveen Kozak opens his laptop on a train and launches Claude Code just as the Wi-Fi drops. He is signed in with his claude.ai subscription, but `/mcp` shows none of his claude.ai connectors, the MCP servers he added on the web.

Waiting a moment is the first move. When a temporary network problem stops the connector list from loading at session start, Claude Code tries the fetch again in the background, up to three times. As soon as one retry gets through, the connectors appear with no action from Praveen.

On a long dead stretch, all three retries may fail. If the connectors still haven't shown up, he restarts Claude Code, which fetches the list afresh.